The 1M token context window is included at standard pricing on Claude 4.6 and later models and on Claude Mythos Preview. Claude Haiku 5.5 is the exception, because it is priced by prompt length. On the covered models, request size does not change the per-token rate. Claude Sonnet 4.6 bills base input at $3 per million tokens, so 9k input tokens cost $0.027 and 900k input tokens cost $2.70. Discounts from prompt caching and from batch processing keep their standard rates anywhere in that window.